# The three stages of the thinking budget in the Claude API (Go SDK)

A thinking budget is a token count, set by the caller, for Claude's internal reasoning. The Anthropic Go SDK builds one with `anthropic.ThinkingConfigParamOfEnabled(budgetTokens)`, and whether that call is right, discouraged or fatal depends on the model in the request.

## Stage one: the standard method

Older models, those outside the families named below, turn thinking on with a budget. Two limits apply: the number must be at least 1024, and it must be smaller than `MaxTokens`.

```go
MaxTokens: 16000,
Thinking:  anthropic.ThinkingConfigParamOfEnabled(4096),
```

A budget of 512 breaks the first limit. A budget of 16000 in this request breaks the second, since equal is not smaller.

## Stage two: deprecated

On Opus 4.6 and Sonnet 4.6 the budget is deprecated. The setting to use on them is adaptive thinking, in which Claude chooses when and how much to reason.

## Stage three: removed

Fable / Mythos 5/5.1/5.2, Opus 4.7+ and Sonnet 5+ do not accept a budget, and sending one returns a 400. They use adaptive thinking as well.

## Writing the replacement

Renaming the helper will not work, because `ThinkingConfigParamOfAdaptive` is not part of the SDK. The adaptive setting is a struct literal that points at a variant:

```go
adaptive := anthropic.ThinkingConfigAdaptiveParam{Display: anthropic.ThinkingConfigAdaptiveDisplaySummarized}
thinking := anthropic.ThinkingConfigParamUnion{OfAdaptive: &adaptive}
```

## A second source of 400 errors

A developer whose budget was rejected may be tempted to switch thinking off altogether with the union's `OfDisabled` variant. That can produce another 400. Claude Opus 5.6, Claude Sonnet 5.6 and Claude Opus 5.5 reject `OfDisabled` whatever the effort level, and Claude Opus 5 rejects it when the effort is `xhigh` or `max`.